**Q: Can two of my scheduled tasks in Claude Code Desktop share a name? I figured the name was only a display label.**

They can't, because the name does more than label the task. Claude Code Desktop converts whatever you type in the **Name** field to lowercase kebab-case, meaning lowercase words joined by hyphens, and uses the result as the task's folder name on disk. A name like "Daily Code Review" becomes `daily-code-review`.

Since the name identifies a folder, it must be unique across your tasks. If you want similar reviews for two projects, give them distinct names, such as "Daily Review Web" and "Daily Review API".